**Administrator's briefing: Claude Code 2.1.280**

Four items in the Claude Code 2.1.280 release of September 22, 2026 concern people who manage Claude Code for an organization.

*Default model by plan.* Team Standard and Pro had defaulted to Sonnet. The release changed both to Opus, the default that Max, Team Premium and Enterprise already had.

*Location of the Routines setting.* In Claude Code on the web, the admin setting that turns Routines on or off was moved. Its new path was Admin settings → Capabilities → Remote sessions, and an admin who starts from the Claude Code admin page finds a link to it there.

*Claude Tag in Slack.* Claude's threads in Slack channels received three native Slack elements: the Working indicator, the Stop button and a thread title. The indicator stays up until Claude finishes, and pressing Stop interrupts the task. A second addition applies under a Restrict or Channel only guest setting. When a guest joins a channel, or the last guest leaves, and that changes how Claude responds there, a short notice appears in the channel.

*Self-hosted runner.* Git commands inside the runner's lifecycle hooks began to ignore hook folders and programs named in the runner's shared git files. In those hooks, local-path remotes and `git://` remotes started to need the `GIT_ALLOW_PROTOCOL` variable. An organization whose lifecycle hooks fetch from a directory on the runner, or from a `git://` address, has to set that variable, and one that relied on a hook folder or program named in the shared git files should expect git in lifecycle hooks to disregard it.